**Timeline: from buying Claude Ultra on Android to a first API request**

Suppose a developer subscribes to Claude Ultra inside Claude for Android and wants the $200 USD in monthly Claude API credits that the plan includes. Here is how the first days unfold.

*Purchase day.* Buying through the mobile app doesn't disqualify the plan: subscriptions purchased through Claude for iOS or Claude for Android are eligible. Ultra is also on the eligible list, alongside Max and Team, whereas Free, Pro, and Enterprise are not. The credits can't be claimed yet, though.

*The first week.* New subscribers have to spend 7 days on an eligible plan before claiming. The plan also has to be active and in good standing.

*After 7 days.* The developer opens claude.ai in a web browser, which is where the claim takes place even for plans bought on a phone. Under **Settings > Billing** (a Team plan would use **Organization settings > Billing**), the **API credits** section asks which Claude Console organization should receive the credits. Selecting one and linking it accepts the program terms.

*Once linked.* In the Console, the Billing page at `platform.claude.com/spending/billing` has a **Promotional credits** section showing the credit amount and its expiry date. The developer makes a first API request in the linked organization.

*Back in the apps.* Chatting in Claude and working in Claude Code feel the same as before, because the API credits don't change the plan's usage limits in either product.